**Bridging a few long gaps for less than the 1-hour price**

A session on Claude Sonnet 5.5 with occasional waits of 6 to 32 minutes can hold its prompt cache without using the 1-hour duration. In Anthropic's 20-issue triage test on the Messages API, refreshing the 5-minute cache with small extra calls beat the 1-hour setting by an average of 16% with 5% of turns paused (13% to 20% across three runs) and by 8% with 10% paused (3% to 10%). These refreshing calls are known as keep-alive requests.